**Worked Example: Settling Up After Dinner with Versine**

Settling up after dinner is one of the uses that the Versine listing names for its Claude plugin, which handles everyday money with people the user knows. The other examples are asking a friend to pay the user back and setting up a payment that repeats every month. This example follows the dinner case in both directions.

*When a friend paid the bill.* The user tells Claude that they owe a friend for the meal. Through Versine, Claude can check the user's balance, find the friend among the user's contacts and draft a payment. At this point the money has not moved. The Versine listing states that nothing leaves the account until the user reviews it and approves it with their passkey in the Versine app, so the user opens the app, reads the draft and approves it there.

*When the user paid the bill.* The direction reverses, and the user wants to be paid back. Claude can find the contact and draft a request instead of a payment. It can also check recent activity on the account if the user asks.

The plugin's tools for paying and requesting money are these six:

- `settle_up`
- `settle_up_group`
- `ask_to_settle`
- `ask_to_settle_group`
- `cancel_request`
- `get_request_approval`

By their names, `settle_up` matches the first case and `ask_to_settle` matches the second. Each has a counterpart ending in `_group`, namely `settle_up_group` and `ask_to_settle_group`.